**Are `iat` and `exp` in the Zoom plugin's Cobrowse token examples in seconds, with the token lasting an hour? That's how I read them.**

You read them correctly. In the Cobrowse SDK authorization reference of the partner-built Zoom plugin (Anthropic's knowledge-work-plugins repository), the customer and agent JWT examples both set the two timestamp claims like this:

```javascript
iat: Math.floor(Date.now() / 1000),
exp: Math.floor(Date.now() / 1000) + 3600
```

Here `iat` is the issued-at timestamp, computed as the current time in seconds, and `exp` is the expiration timestamp, set 3600 seconds later. That gives each example token a one-hour lifetime. The hour is the value the examples use; the reference's security guidance itself says to use reasonable expiration times.